Claude Duet still has parts that are changing, Anthropic said in its safety post updated December 10, 2026: how often it asks for approval, how users sign in, and how well the sensitive-information checks tell what's private from what's harmless. Users can tell Claude Duet in plain words what they'd like to see or what went wrong, and it will file a report for Anthropic's team.